Forcing general principles and capping the number of specifics allowed into any change were the two remedies one company adopted when its agent-improvement loop overfitted. The early version of that loop handled a mistake by encoding the individual case, so patches piled up while the system got no smarter. The loop is run by Claude Code for medical coding, the assignment of billing codes to medical records, and the company is Cainex. Its co-founder and CTO, Uriah Israel, gave this account in "The Claude Code guide for startups" of August 20, 2026, saying, "It didn't start this clean."